Priya had just become the IT administrator at a logistics firm of growing size, and her manager handed her three loose requests about the team's Claude access. People should sign in with their company login, new accounts should be arranged properly, and the company directory should stay connected. She did not know whether these were one topic or three.

In the Claude Help Center they sit together in one collection, named "Identity management (SSO, JIT, SCIM)". Its stated purpose is configuring single sign-on, provisioning, and directory sync for a team, which matches her three requests in order. SSO is short for single sign-on, while JIT and SCIM are the two provisioning options that the collection names. The collection holds 15 articles in total. Priya opens the Claude Help Center, goes to that collection from the list of all collections, and picks the article for each task from there.